**Q: We're new to Zoom's APIs and want to update the content shown on our room screens, swap background images and hook up calendars. What permission do we request?**

The Zoom classic OAuth scope `room:write:admin` is listed with all of that in the classic scopes reference of the Zoom plugin (`partner-built/zoom-plugin` in anthropics/knowledge-work-plugins). Its Digital Signage APIs handle content items, content folders, URLs, image or video files, library playlists, the rooms those playlists are published to, and Update E911 digital signage. For the Zoom Rooms background image library, it covers adding, updating and deleting both folders and content. On the calendar side, it includes adding a calendar resource to a calendar service, deleting a calendar resource, deleting a calendar service and starting the calendar service sync process.